**Q: To keep things simple, could I make one user profile for all my customers and attach it only to their first Claude API call?**

That shortcut misses on both counts. Attribution works by creating a user profile for each end customer, meaning each customer who uses Claude through your product or platform. Anthropic gives every profile an opaque ID, and you send that ID on every request you make for that customer, not only the first. If three developers buy API access through your gateway, you create three profiles and tag each developer's requests with the matching ID. This is what lets Anthropic tell their traffic apart, so that a restriction or ban can apply to one profile instead of your whole organization.